Getting Claude to answer from records stored in MongoDB takes several pieces of work: libraries must be installed and a database configured, the data must be prepared for ingestion and for queries, vector search indexes must be created, and a Claude model must generate precise responses from the retrieved context. That pattern is called retrieval-augmented generation, or RAG. All of these topics appear in one Claude Cookbook tutorial dated March 6, 2024, titled "How to build a RAG system using Claude and MongoDB".